After a 400 error caused by a backup model in `fallbacks`, the developer of a chemistry lab notebook has an idea: catch refusals in the app's own code and resend the conversation to that same model. The notebook runs long simulations as async tools, where a call keeps running and reports later.

Moving the retry into the application doesn't remove the requirement. On the Claude Messages API, when a request has the wait tool, a running result, or a late result, a model that you fall back to on the client side must support async tools too. A running result reports that a call is still in progress, and a late result follows it in a later message.

Before resending, the retry code should check whether the request contains any of those three things. If it does, the code chooses only among models with async tool support.